To cover all Slack channels beginning with `inc-` in Claude Tag, write `inc-*`; to cover any name with `-confidential-` inside it, write `*-confidential-*`. The asterisk stands for any run of characters, a `?` stands for exactly one, and letters stay lowercase as in Slack names. A pattern can be 80 characters long at most, and each list takes up to 50. These channel name patterns go in **Blocked channel patterns** or **Auto-join channels**.